**The price of a longer-lived cache entry**

Prompt caching on the Claude API bills two operations as multiples of the model's base input price. A write stores a prompt prefix and costs 1.25× with the 5-minute TTL (time to live) or 2× with the 1-hour TTL. A read reuses the stored prefix, and its multiple depends on the model:

| Model | Cache read |
|---|---|
| Claude Fable 5.2, Claude Fable 5.1, Claude Mythos 5.2, Claude Mythos 5.1 | 0.025× |
| Claude Opus 5.6, Claude Opus 5.5, Claude Sonnet 5.6, Claude Sonnet 5.5 | 0.05× |
| Other models | about 0.1× |

The 2× write is worth paying only when the longer lifetime turns a miss into a hit. With continuous traffic, or an agent loop whose turns generate in well under 5 minutes, no such miss exists: each request renews the entry, so the 5-minute TTL is strictly cheaper and the 1-hour TTL adds a higher write bill and nothing else.

The premium earns its cost in a single window, when requests sharing the prefix start 5 to 60 minutes apart. A user who replies after 20 minutes falls in it, as does an agentic side-task or a generation that keeps the prefix unread for more than 5 minutes.

The first row of the table changes the answer inside that window. At 0.025×, a read is nearly free and a miss is far more expensive relative to a hit. On those four models it usually costs less to keep the default 5-minute TTL and send keep-alives, which are repeats of the previous request with `max_tokens: 0` timed shortly before expiry. This approach beats the 1-hour write at their prices unless pauses regularly come close to an hour.